**Hook script runs `npm install <package>`. Claude plugin directory scan refused it. Fix?**

For organizations with Verified status, running or installing an npm package without a lockfile from a hook, a skill's `` !`…` `` line, or a script triggers **Installs code in a way the directory can’t check**. A bare `npx <package>@1.2.3` counts too. In the root of the plugin folder, run:

```bash
npm install --save-exact --save-prod <package>@1.2.3
```

Commit `package.json` and `package-lock.json`, delete any install command from the plugin, and call the package this way:

```bash
npx -y <package>@1.2.3
```

If the tool lives in the user's own project, use `npx --no-install <tool>` instead. A lockfile beside `package.json` in the plugin root still gets a reviewer hold.